An industry analyst writing a briefing asks whether an organization can run Claude inside a building it controls instead of reaching it elsewhere. According to Anthropic's announcement at AWS re:Invent, it can do so with Claude via AWS AI Factories, which brings Claude models into a customer's own data center. AWS deploys and operates the infrastructure there.

Anthropic gave the reason for the offering: regulation and sovereignty rules require some organizations to keep their most sensitive data in their own data centers, where Claude had not been available until then. It said this was the first time that AWS and Anthropic were bringing Claude models on premises. For her briefing, the analyst can separate the roles clearly: the data center belongs to the customer, and AWS deploys and operates the infrastructure.